**Q: I want to use a Covered Model on Microsoft Foundry and 30-day retention is fine for us. I found steps for doing this in the Claude Console. Do I follow those?**

Skip the Claude Console steps, since they aren't the route for Foundry. Covered Models are the Claude models that require 30-day data retention unless you qualify to use them with zero data retention. To use them on Microsoft Foundry with 30-day retention, follow the support article "Data retention practices for Covered Models":

https://support.claude.com/en/articles/15425996-data-retention-practices-for-covered-models

A Claude Console organization's data retention settings don't apply to calls made through Foundry. For those calls, Anthropic configures retention per Azure subscription.